EFS approval comes in two kinds. One lets a company use Enterprise Frontier Safeguards (EFS) itself, and the other lets it offer EFS to its customers, which is in beta. They follow an order: a company not yet approved to use EFS applies for EFS first. Offering it then requires Anthropic's approval. Questions about that approval go to the company's Anthropic account team, and a company without an account team contacts the Anthropic sales team at claude.com/contact-sales.